**The Tunnels admin page in claude.ai**

The Tunnels page at https://claude.ai/admin-settings/tunnels, found under **Organization settings > Tunnels** in claude.ai, is where an Owner or Primary Owner of a Claude Enterprise organization goes to open an individual MCP tunnel's page. Two repair actions connected with a tunnel carry a standing restriction. Running setup and revoking a certificate authority (CA) are done only when a documented step or fix directs you to them.